"Send new contact invitation" is the Zoom Team Chat endpoint listed under Invitations in the granular OAuth scopes reference of the Zoom plugin, a partner-built plugin in Anthropic's knowledge-work-plugins repository. Two scopes are given for it: the unsuffixed `team_chat:write:contact_information` and its admin variant, `team_chat:write:contact_information:admin`. The scope name refers to contact information rather than invitations, and it uses the `team_chat:` prefix with the `write` action.